A company or developer that builds Claude into its own product is advised to make its own evaluation of the rules that apply to that product and its related services. Anthropic aims to support builders with their transparency obligations, yet it directs them to carry out this assessment independently. The provision to examine is Article 50 of the EU AI Act.